A medical writer faces a blank paragraph on keeping a drug trial free of outside influence and would like wording to start from.

The clinical trial protocol template in Anthropic's anthropics/healthcare repository, part of the clinical-trial-protocol skill, offers example text under 10.1.12 Conflict of Interest Policy. It opens: "The independence of this study from any actual or perceived influence, such as by the pharmaceutical industry, is critical."

Two commitments follow. Any actual conflict of interest of persons with a role in the design, conduct, analysis, publication or any aspect of the trial will be disclosed and managed. Persons with a perceived conflict will be required to have it managed in a way appropriate to their participation in the trial's design and conduct.

This wording is a guide. The writer can incorporate it as written, tailor it to the protocol, or delete it if it does not fit.